**FAQ for course staff: grade analysis with Claude's code execution tool**

The code execution tool is a Claude API feature that lets Claude run Python in a sandboxed container hosted by Anthropic. Teaching staff raised these questions before using it on exam results.

**Our gradebook is an old `.xls` file. Is that accepted?**
Yes. Data uploads can be CSV, Excel (`.xlsx` or `.xls`), JSON or XML.

**What about photographed whiteboards and students' scripts?**
Images are supported as JPEG, PNG, GIF or WebP. Text files such as `.txt`, `.md`, `.py` and `.js` form the third upload category.

**Can Claude run statistics and plot the score distribution?**
The container already has pandas, numpy, scipy, scikit-learn and statsmodels for data science. For visualization it has matplotlib and seaborn. The math libraries sympy and mpmath are there as well.

**We want the summary as a spreadsheet, a document or slides. Which libraries cover files?**
The file-processing set consists of openpyxl, xlsxwriter, pillow, pypdf, pdfplumber, python-docx and python-pptx. General utilities are tqdm, python-dateutil, pytz and sqlite3.

**A colleague wrote last year's analysis with a specialist package. Can Claude install it?**
No. The container has no internet access, so nothing can be installed at runtime and the code is confined to the pre-installed libraries. An analysis that depends on another package has to be rewritten with what the container already offers.

**Is there a precaution for saving the files that Claude produces?**
Sanitize each filename with `os.path.basename()` in Python or `path.basename()` before writing a downloaded file to disk, which prevents path traversal attacks, and write to a dedicated output directory.